After an update to Claude Desktop 6.28899.2, released 2026-11-19, some users could find that plugins stored in their skills folders no longer ran, that those plugins' hooks and servers had stopped, and that `/plugin-authoring` was unavailable, while plain skills kept loading. The release listed this as a breaking change. It is the usual result of an administrator having turned off the managed configuration key `userPluginMarketplacesEnabled`.